Two people share a company's TRES Finance books, and one of them asks Claude for a fresh run of gains and losses without knowing whether her colleague already started one that morning.

The tres-cost-basis skill in the TRES Finance plugin for Claude Code tells Claude to check the calculation status with `costBasisGetStatus` before running anything, then act on the `status` value:

- `IN_PROGRESS`: say the calculation is already running and offer to wait for it to finish.
- `DONE`: show when it last finished, from `lastFinishedAt`, and ask whether to recalculate now or view the existing results.
- `ITEM_NOT_FOUND`: the organization has never calculated cost basis, so trigger the calculation directly.

If her colleague's run is underway, she is told so and offered the wait. The skill says this step ensures the user has fresh results and understands the calculation state before viewing data.